# Below, At and Above: Comparing the ELA Tiers

In Anthropic's `k12-lesson-differentiation` skill (k12-teacher-skills repository), the English language arts (ELA) reference sorts a differentiated lesson into three tiers that run from supported access to independent analysis.

| Tier | Entry point | What the student does |
|---|---|---|
| Below | Supported access leading to scaffolded production | Reaches the task through chunked reading, pre-taught vocabulary, annotation guides and sentence supports |
| At | Standard engagement | Reads the text and completes the task as designed |
| Above | Independent analysis or synthesis | Goes past retrieval to author's craft, evaluation, cross-text connection or generative production |

**What the tiers share.** Rule R3, which the reference describes as the foundational principle of ELA differentiation, puts the same grade-level text in front of all three groups. Text complexity is left alone, and access to the text is what gets adjusted. The reference argues that handing an easier text to below-level students shuts them out of grade-level engagement and does not build toward it. Rule R2 adds that the essential question is also common to every tier.

**What differs.** The supports differ and the tasks do not. R2 insists that engagement be preserved at the Below tier, so Claude is told not to give richer texts or prompts to At and Above students while assigning drill-like work to Below students.

**Where the Below scaffold starts.** The Learning Commons Knowledge Graph, a connector that supplies academic standards and their progressions, may name a prerequisite standard. In that case Claude is to identify the reading or writing skill students already hold from it and design the below-level scaffold as a bridge from that prior skill to the grade-level task.